**Q: Can a command dodge my Claude Code Bash deny rule by being prefixed with `sudo` or `env`? I also allow `find` and `rm` broadly.**

Claude Code 2.1.113 (April 17, 2026) tightened all three areas with security changes.

- **Deny rules** began matching commands wrapped in `env`, `sudo`, `watch`, `ionice`, `setsid` and similar exec wrappers, which are commands that run another command.
- **`Bash(find:*)` allow rules** stopped auto-approving `find -exec` and `find -delete`.
- **`Bash(rm:*)` allow rules**, on macOS, began treating `/private/{etc,var,tmp,home}` paths as dangerous removal targets. That pattern stands for `/private/etc`, `/private/var`, `/private/tmp` and `/private/home`.

The `/private` change was specific to macOS.